Recruiters using a hiring-pipeline assistant each connect their own chat workspace, and the Go developer behind it has been packing the internal account number into a label string to remember whose logins are whose.

Claude Managed Agents offers a cleaner place for that number. A vault holds credentials for the MCP servers that an agent uses, and it is created with both a readable name and a metadata map. In the Go SDK, the beta call is `client.Beta.Vaults.New`:

```go
vault, err := client.Beta.Vaults.New(ctx, anthropic.BetaVaultNewParams{
    DisplayName: "Alice",
    Metadata:    map[string]string{"external_user_id": "usr_abc123"},
})
if err != nil {
    panic(err)
}
```

`DisplayName` takes a plain Go string, with no `anthropic.String` wrapper. `Metadata` is a `map[string]string`, which suits values such as the recruiter's external user ID. The returned `vault.ID` is what later calls use to add credentials and to attach the vault to a session.